**Q: I'm checking the output of Anthropic's initiating-coverage skill against our template. I have revenue by product and revenue by geography already. What other charts on the company's financials should be there?**

Five more are required. In Task 4 of the initiating-coverage skill, from Anthropic's financial-services repository, the Financial Performance group adds these to chart_03 (revenue by product) and chart_04 (revenue by geography):

- chart_02: Revenue Growth Trajectory
- chart_10: Gross Margin Evolution
- chart_11: EBITDA Margin Progression
- chart_12: Free Cash Flow Trend
- chart_14: Scenario Comparison (Bull/Base/Bear)

Notice that chart_14 sits in this group even though the skill also has a group named Scenario Analysis. All five belong to the 25 required charts, so none of them is an optional extra.